During review of a pull request for a houseplant-care chatbot, a teammate notices one new line meant to cut token spending and asks, out of curiosity, what data-handling status it carries. The line uses effort, the Messages API parameter that controls how many tokens Claude spends on a response. In the Python SDK:

```python
client = anthropic.Anthropic()

response = client.messages.create(
    model="claude-opus-5-6",
    max_tokens=4096,
    messages=[{"role": "user", "content": "Why are my fern's leaves turning brown?"}],
    output_config={"effort": "medium"},
)
```

Effort is eligible for zero data retention, with one qualification: restrictions apply to the group of models designated Covered Models. It is also eligible for HIPAA. Both statuses are stated for a single applicable endpoint, `/v1/messages` with `effort`. The author can therefore answer with two eligibilities, the Covered Models caveat on the first, and the endpoint they refer to.